**Okay, Alice just clicked "Connect Slack" in our PHP app and I've made her a vault. What's the next call so her Claude agent can use the Slack MCP server?**

Add a credential to that vault, the Claude Managed Agents credential store, with the beta call `$client->beta->vaults->credentials->create`. It takes `vaultID`, a `displayName` and an `auth` array of type `mcp_oauth` that points at Slack's MCP URL and holds her access token, its expiry and a `refresh` block:

```php
$credential = $client->beta->vaults->credentials->create(
    vaultID: $vault->id,
    displayName: "Alice's Slack",
    auth: [
        'type' => 'mcp_oauth',
        'mcp_server_url' => 'https://mcp.slack.com/mcp',
        'access_token' => 'xoxp-...',
        'expires_at' => '2026-04-15T00:00:00Z',
        'refresh' => [
            'token_endpoint' => 'https://slack.com/api/oauth.v2.access',
            'client_id' => '1234567890.0987654321',
            'scope' => 'channels:read chat:write',
            'refresh_token' => 'xoxe-1-...',
            'token_endpoint_auth' => [
                'type' => 'client_secret_post',
                'client_secret' => 'abc123...',
            ],
        ],
    ],
);
```

Then list `$vault->id` in `vaultIDs` when creating her sessions.